**Choosing Between `Aggregate()` and `CollectAsync` for C# Streams on the Claude API**

A streamed request in the Claude API C# SDK ends in a complete `Message` holding content, tool inputs, stop reason and usage. The SDK assembles that object itself, so writing code to piece it together from delta events (the incremental updates in a stream) is the wrong approach. The decision to make is which built-in route to take, and it depends on whether the individual events matter.

*Only the finished message is needed.* Call `.Aggregate()` on the stream. No loop is involved:

```csharp
Message message = await client.Messages.CreateStreaming(parameters).Aggregate();
```

*The events and the finished message are both needed.* Attach a `MessageContentAggregator`, a helper that gathers events while the loop reads them, and ask it for the result afterward:

```csharp
var aggregator = new MessageContentAggregator();
await foreach (RawMessageStreamEvent streamEvent in client.Messages.CreateStreaming(parameters).CollectAsync(aggregator))
{
    // handle streamEvent here
}
Message message = aggregator.Message();
```

*The stream comes from `client.Beta.Messages` and events are being handled.* The same collecting approach applies, but the helper type is `BetaMessageContentAggregator`.

In both snippets, `parameters` is a `MessageCreateParams` object.

These routes are alternatives and should not be combined. Every pass over a stream returned by `CreateStreaming` sends a new request to the API. Looping over a stream and afterward calling `.Aggregate()` on it makes two passes, and therefore two requests. A program that wants to show progress and also keep the result should use `CollectAsync`, which does both in one pass.